**"Revoke, then reissue" for Admin API keys?**

*Asked:* My habit with credentials is to kill the existing one and then mint its successor, so two never exist at once. Same deal for the key our workspace-provisioning tool uses with the Claude Admin API?

*Answered:* Reverse that order. When you replace an Admin API key (the key that manages and reports on an organization), deletion is the final step, for Console and Enterprise keys alike. Two things happen before it: you create the new key, and you move the tool onto it and see its calls succeed. Both keys exist during that stretch. Only afterward do you delete the old one, on the Admin keys page in the Claude Console for a Console Admin API key, or on the API settings page in claude.ai for an Enterprise Admin API key.